A sales proposal prompt for Claude works well when it names the client, identifies the source documents, lists the slides and gives a rough length. One example names Midwest Regional Health as the client and points to discovery call notes, an RFP, a competitive analysis and a pricing sheet. It requests an executive summary, the client's challenges, the solution, implementation approach, pricing, a case study, and timeline and next steps. It ends that part with "Keep the deck to about seven slides."